A Messages API call that names its inference geography, meaning a request to `/v1/messages` that carries the `inference_geo` parameter, is the applicable endpoint for Claude Platform's data residency handling statuses. In the HIPAA column, that status reads Eligible. So the feature that controls where Claude inference runs, data residency, is eligible for HIPAA readiness. Only supported models accept the parameter; models older than Claude 4.6 return a 400 error when a request includes it.